**Questions and answers: watching several Claude Code sessions at once**

*Can my terminal tell me which session needs me?*
It can if it implements the OSC 7501 Program Status Protocol. Such a terminal can mark each interactive Claude Code session as working, waiting on you, or done, which is useful for long tasks and for several parallel sessions.

*What do I enable in Claude Code?*
You enable nothing. You need Claude Code v2.1.295 or later, which `claude --version` confirms in your shell, and a session started outside tmux. Consult the terminal's documentation to learn whether it implements the protocol and where it displays the status.

*The small glyph at the start of my tab title is missing. Is something broken?*
That is expected in a terminal that reports support for the protocol. Since the terminal presents the session's state on its own, Claude Code omits the status glyph that it puts before the title in other terminals.

*I set `CLAUDE_CODE_DISABLE_TERMINAL_TITLE=1`. Does that matter?*
Yes. While the variable is `1`, Claude Code neither checks whether the terminal supports the protocol nor reports any session status. Unset it to see status.

*How do I see the state of a background session?*
Look at its row in agent view, or attach to the session so that your terminal shows its status. Status reporting during attachment requires Claude Code v2.1.326 or later.

*I updated Claude Code, but my attached background session still shows nothing. Why?*
The session may still be running the earlier version. Run `claude respawn <id>` in your shell to restart it.